**Trimming context without paying more for advice**

An agent that drops older thinking from its conversation can end up paying more for calls to Claude's beta advisor tool, even though the guidance is no worse. The extra cost comes from advisor-side cache misses, triggered when `clear_thinking` uses a `keep` value other than `"all"`. With thinking on and no explicit configuration, Opus models before Claude Opus 4.5, Sonnet models before Claude Sonnet 4.6 and Haiku models through Claude Haiku 4.5 default to `keep: {type: "thinking_turns", value: 1}`, which has this effect. The other context editing option, `clear_tool_uses`, lacks full compatibility with advisor tool blocks.